Onboarding a reporting job that should have different Claude API access from an existing chat service is a common moment to revisit federation settings. If both run under Idira Secure Workload Access (SWA) and use Workload Identity Federation, leave the chat service's configuration as it is and don't widen its match to cover the job's SPIFFE ID. The pairing to preserve is a single rule per service account. The reporting job therefore receives a new Anthropic service account and a new federation rule that targets it.